**Q: Our team pins the Anthropic Java SDK at 2.14.0. Is there anything in the next release that would justify a bump? We mainly care about caching and newer models.**

Version 2.15.0 of the Anthropic Java SDK, released on 2026-02-19, touched both areas. For caching, it added top-level cache control, also called automatic caching. For models, it added claude-sonnet-4-6 and deprecated haiku-3, so check whether your code still depends on haiku-3. The client also gained a connection pooling option in that release. All four changes arrived after 2.14.0, so 2.15.0 is the first version that gives you automatic caching or SDK support for claude-sonnet-4-6.